**A misconfigured added host keeps accepting MCP tunnel calls**

Calls fail on a Docker Compose host that carries the wrong tunnel domain or ID, because the host doesn't stop taking them. For a Claude Enterprise MCP tunnel with a server certificate you supplied, the remedy is per host: edit the added host's `.env`, and give it a connect token when the tunnel ID has changed. Every host with an edited `.env` or a new token then has the change applied, singly and not all together. These steps exclude research preview tunnels on releases before 3.0.0.